**`streamDownload` in the Zoom plugin**

`streamDownload` is the function that the Recording Download Pipeline in the partner-built Zoom plugin (anthropics/knowledge-work-plugins) shows for large Zoom recordings. It streams the download to avoid memory issues and sets the axios options `maxContentLength` and `maxBodyLength` to `Infinity`. Progress is worked out by adding up the bytes delivered in `data` events and comparing the sum with the `content-length` response header.

```javascript
const response = await axios({
  method: 'GET',
  url: downloadUrl,
  headers: { 'Authorization': `Bearer ${accessToken}` },
  responseType: 'stream',
  maxContentLength: Infinity,  // Allow large files
  maxBodyLength: Infinity
});
```